Per-user sign-in in Claude Desktop on 3P, the desktop app running on a third-party inference provider, has users sign in inside the app through AWS IAM Identity Center, Google or Workforce Identity, or Microsoft Entra ID. With the Enterprise Admin Console, users sign in with their work email, restart, and then sign in to the provider. People moving from Claude Enterprise should expect a new sign-in screen and should expect to sign in again occasionally.